**Refusing an action and telling both sides why**

Priya maintains a server-setup assistant built on the Claude Agent SDK. She wants it to refuse certain file operations, but a silent refusal would leave the model without a reason and the operator without an explanation.

A `PreToolUse` hook fits. A hook is a callback function that the SDK runs when an agent event occurs, and `PreToolUse` fires before a tool call. The callback's return value can block the call and address both audiences through three fields:

- `permissionDecision: 'deny'` stops the tool call.
- `permissionDecisionReason` gives the model the reason.
- `systemMessage` shows the user what happened.

In Python, Priya's callback returns this when a path starts with `/etc`:

```python
return {
    "systemMessage": "Remember: system directories like /etc are protected.",
    "hookSpecificOutput": {
        "hookEventName": input_data["hook_event_name"],
        "permissionDecision": "deny",
        "permissionDecisionReason": "Writing to /etc is not allowed",
    },
}
```

For any other path it returns `{}`, so normal permissions apply.